A business intelligence developer has written a thorough guide telling an AI agent which tables hold which metrics. He plans to launch it in chat next week and considers the work finished. Then a product manager's first test question is "what's driving this dip?"

Anthropic's data team started in the same place with its Claude Tag analytics agent in Slack. Its initial plan was a single "knowledge skill," a markdown instruction file teaching Claude which tables to use and how the semantic layer is organized. The team quickly determined that this would produce correct numbers but stop short of useful insights. Data consumers tend to ask open-ended, ambiguous questions, such as requests for a month-end forecast or a funnel view. Answering them requires knowing how an analyst would work with the data, beyond knowing where it lives.